Sofia, a paralegal, packaged her contract-summary instructions into a folder, zipped it, and tried to add it to Claude. The upload failed, and repeating it with the same file changed nothing.

She is uploading a custom skill, which teaches Claude a specific workflow and is added as a ZIP file in Customize > Skills. Four common reasons explain upload failures, and she can check them in turn:

- The ZIP file exceeds size limits.
- The name of the skill folder doesn't match the skill name.
- The required skill.md file is missing.
- The skill name or description contains invalid characters.

In Sofia's case, she had renamed the folder without renaming the skill. After making the two names match, she zips the folder and uploads it again.